**Does Anthropic keep track of my tunnel's server certificate expiry? And do I need to bounce the proxy after putting in a new cert?**

Watching the expiry date is your job, and no restart is needed. Whoever operates a Claude Platform MCP tunnel deployment (research preview) must monitor the server certificate and renew it before it expires. Once the new certificate is in place, the tunnel proxy notices on its own: it polls the file named by `tls.cert_file` and reloads it automatically, in both the programmatic-access and manual flows. In the Docker Compose setup, `config/mcp-proxy.yaml` defines that path:

```yaml
tls:
  cert_file: /data/tls.crt
  key_file: /data/tls.key
```